**An inventory that stops at 25**

Over a school year, a teacher has published dozens of hosted lesson pages. The developer who maintains her TypeScript Agent SDK helper notices that its inventory never shows more than 25 of them and starts looking for lost pages.

The cap comes from a default in the `Artifact` tool, which publishes and lists hosted artifact pages. A listing without `limit` returns up to 25 artifacts. The `limit` field sets the most that one listing returns and accepts values from 1 to 200:

```json
{ "action": "list", "limit": 120 }
```

Any `limit` above 50, including the 120 shown here, requires Agent SDK v0.3.292 or later, so the developer checks the installed version first. With `"list"`, `scope` is the only other field allowed besides `limit`. The tool is off by default in Agent SDK sessions.